**Switching a skill off without moving files around**

To see how Claude Code handles a request without her skill (a `SKILL.md` instruction file), Fatima, a QA engineer, has been dragging its folder to the desktop and back. She is running a baseline comparison: the same prompts in fresh sessions, once with the skill available and once without.

The right way to turn the skill off depends on where it comes from. For a personal or project skill, she sets it to `"off"` in the `skillOverrides` setting:

```json
{
  "skillOverrides": {
    "summarize-changes": "off"
  }
}
```

The `/skills` menu can write this entry: highlight the skill, press `Space` to cycle states, then `Esc` to save to `.claude/settings.local.json`.

For a skill that a plugin provides, she uses `claude plugin eval`, which repeats each run with no plugin loaded. Skills from plugins installed from a marketplace aren't affected by `skillOverrides`.